After a product manager reworded the system prompt of a houseplant-diagnosis chat, older conversations on Claude Opus 5.5 started failing with this 400:

```text
messages.7.content.0: Invalid `signature` in `thinking` block. The block is bound to a different conversation. Remove the block, or set `thinking.block_binding.prefix_mismatch_behavior` to "drop_block".
```

This is preserved thinking in `error` mode. The block's `signature` recorded the system prompt, tools and messages before it, and the request no longer matches. The API rejects it before any output, and resending the identical body fails the same way.

The message names two ways out: remove the block, or have the API drop it. The second needs the beta header, and loses the reasoning after the edit point:

```http
anthropic-beta: thinking-binding-controls-2026-08-01

"thinking": {"type": "adaptive", "block_binding": {"prefix_mismatch_behavior": "drop_block"}}
```